Ines separates work from hobbies by pointing `CLAUDE_CONFIG_DIR` at `~/work-profile/.claude`. When she starts Claude Code in `~/work-profile`, the approvals in that folder's `.claude/settings.local.json` work immediately. In other new folders they wait until trust is accepted, and she wants to know why.

That folder is her configuration home: the home directory, or a directory whose `.claude` subdirectory is set as `CLAUDE_CONFIG_DIR`. Started there, Claude Code applies the folder's `.claude/settings.local.json` right away, without running git to check who supplied the file and without waiting for workspace trust.

One exception matters if Ines later moves the profile into her dotfiles repository. When the `CLAUDE_CONFIG_DIR` directory sits inside a git repository and Claude Code keeps her local settings at the repository root instead, it holds the rules like anywhere else. The file also remains local scope, so it isn't read in every project.